Anthropic's internal agentic-coding benchmark is a set of 370 repository tasks that supports several figures in the Claude Platform guidance on balancing cost and intelligence. Each task is graded by the tests that already belong to its repository. For the API figures, Anthropic ran a plain API agent with model output capped at 128,000 tokens.